**review-reputation on calls versus coupons**

The review-reputation skill in Anthropic's Small Business plugin covers ways of winning back customers who have stopped buying. Among its instructions, Claude is to say plainly when a call from the owner beats a coupon. The skill illustrates the point with a high-spending customer: an email to someone who spent USD 9,000 reads as a mailing list.